Setup just succeeded for a museum's collections database, and the developer wonders whether to discard the credential he pasted at the prompt. He is replacing the certificate authority (CA) that setup created for the museum's Claude Enterprise MCP tunnel, and that credential is the setup token, which an Owner created for the job.

He should hold on to it until a tool call through the tunnel passes, since an unchanged CA fingerprint would send him back to deleting the CA and running setup again. After the test passes, he asks an Owner to go to **Setup tokens** and revoke every setup token obtained for this replacement, skipping any already revoked. On a Helm install there is one more cleanup: delete any `tunnel-setup` Secret.